Placing the old value beside the new one lets a reviewer see exactly what a CRM edit would alter. In Anthropic's example of cleaning up a stale deal, a suggested close-date change appears as `closedate`: May 15 → June 15, backed by a customer email saying "should be mid-June." The next step gets the same treatment under its HubSpot property name, `hs_next_step`. This side-by-side framing, with the supporting email or meeting cited, is used for every proposed field change in the crm-autopilot skill's example, part of the Small Business plugin.